A company with a connected Slack Enterprise Grid wants one more of its workspaces in Claude Tag, but the manual addition is refused. The workspace still gets set up automatically once someone uses Claude in it for the first time. Separately, a brand-new connection to a workspace or Grid can be made by an organization owner. These are the workspace rules of Claude Tag read-only mode, which accompanies the beta Claude Tag API available only to Claude Enterprise organizations.